**Can I pick how long Claude Code caches my main conversation? I tried giving it `30m` and nothing happened.**

You can pick, but only between two values. The main conversation's prompt cache time to live (TTL) is controlled by the `promptCacheTtl` setting or the `CLAUDE_CODE_PROMPT_CACHE_TTL` environment variable. Each accepts `5m` or `1h`, and Claude Code ignores anything else, which explains why `30m` had no effect.

```bash
export CLAUDE_CODE_PROMPT_CACHE_TTL=1h
```

Both controls require Claude Code v2.1.242 or later, so check your version as well. They cover the main conversation bucket only: interactive turns, non-interactive `-p` runs, Agent SDK turns, and the helpers run inline with them. If you set both, the environment variable wins over the setting.